The list of custom abilities for a radio station's playlist agent shows five entries with nearly identical names. The cause is a release script that makes the same call whether the ability is new or merely revised.

Two separate create calls exist in the Claude Skills API, and the script needs both:

```http
POST /v1/skills
POST /v1/skills/skill_abc123/versions
```

The first is CreateSkill, which makes a new skill. The second is CreateVersion, `POST /v1/skills/{skill_id}/versions`, which adds a version to a skill that already exists, here `skill_abc123`. The script should call CreateSkill the first time, keep the skill's ID, and call CreateVersion for every later revision. A Managed Agents definition refers to a specific version with an entry such as `{ "type": "custom", "skill_id": "skill_abc123", "version": "1" }`. Skills API calls need no beta header.